**Is `logout --all` the thorough way to end an admin session?**

*I like a clean slate. After using an `org:admin` token with Anthropic's `ant` CLI, I planned to always run this, though I have a dev profile too:*

```bash
env -u ANTHROPIC_BASE_URL ant auth logout --all
```

Don't make it your habit, because it reaches beyond the admin login. That command removes every `ant` profile and every credential, your dev profile included. It is the cleanup step only when there is no other profile to activate.

Since you have one, run `unset ANTHROPIC_AUTH_TOKEN` and then `ant profile activate` with the profile that was active before the login. Afterward, restore `ANTHROPIC_BASE_URL` if you had it set, or close the shell.